Skills, as Anthropic's Claude Skills Cookbook defines them, are organized packages of instructions, executable code and resources that give Claude specialized capabilities for specific tasks. The cookbook suggests thinking of them as "expertise packages." Claude can discover these packages and load them dynamically. The definition names three kinds of content, so a skill can carry code to run and supporting resources in addition to written instructions.